Copying `thinking: {"type": "disabled"}` from a Messages API request into an agent has nowhere to go in Managed Agents. That setting stops Claude from reasoning before it answers on models that accept it, and it relies on a `thinking` field. The Managed Agents agent definition lacks that field. Reasoning stays on for every agent, the product supplies the configuration, and a session signals the activity with an `agent.thinking` event that contains no text.